A deployment script might check three things before a release: which Claude models are available, whether the model ID someone typed is valid, and which canonical model ID an alias stands for. One part of the Claude API was described as covering all three, and it needed no beta header as of December 17, 2024. That part is the Models API.